`client.Messages.CreateStreaming(parameters)` is the method that streams a response in the Claude API C# SDK. It takes a `MessageCreateParams` object, which holds the model, token limit and messages. The stream it returns yields `RawMessageStreamEvent` items, one per streaming event, and C# code reads them with `await foreach`.

```csharp
await foreach (RawMessageStreamEvent streamEvent in client.Messages.CreateStreaming(parameters))
{
    // inspect streamEvent here
}
```